**Q: I keep seeing a Zoom document called "APIs vs MCP Routing" mentioned alongside Claude plugins. Where does it live, and what is it for?**

It belongs to the general skill of the partner-built Zoom plugin, a Claude plugin for planning, building and debugging Zoom integrations. The plugin is published in Anthropic's `knowledge-work-plugins` GitHub repository, and the guide's path there is `partner-built/zoom-plugin/skills/general/use-cases/apis-vs-mcp-routing.md`.

Its job is a single decision: whether a given request should be routed to Zoom APIs, to Zoom MCP (the route where an AI agent chooses tools contextually), or to both. To support that choice, it offers a decision matrix, example requests, three chaining patterns, an MCP fit checklist, client and transport constraints, and routing guardrails.